A maintenance planner knows a press stoppage was written up last night, but it is missing from both downtime rankings on the morning page.

She should look at the top of the list. In the Claude for Manufacturing plugin, the `morning-plant-pulse` skill blocks any downtime record that comes from the `breakdown-diagnosis` skill with no `safety_flagged` value. Such a record is listed first under "Blocked — safety status unknown." It is held out of the ranking by minutes, the ranking by frequency, the totals and the pricing. Rows from the MES and the historian are untouched by this rule.

The stored day record follows the same split. A blocked record sits outside every downtime figure saved there, and `data_problems_count` equals the count of the numbered Data problems table.